# How to Reduce Stored Claude Code Session Data on a Free, Pro, Max, or Ultra Plan

Session data can sit on your computer, in cloud sessions, and in copies held by Anthropic. Each place has its own control.

**1. Check the retention period tied to your privacy setting.** Open claude.ai/settings/data-privacy-controls. If you allow data use for model improvement, Anthropic retains your Claude Code data for 5 years. If you don't allow it, the period is 30 days. You can change the setting whenever you like.

**2. Adjust the local transcript window.** Claude Code writes session transcripts in plaintext under `~/.claude/projects/` so that sessions can be resumed. They are kept for 30 days by default, and `cleanupPeriodDays` changes that period. Transcripts from sessions that were started or most recently continued in Claude Desktop or Cowork are exempt from the limit by default.

**3. Delete cloud sessions you no longer want.** Any individual cloud session can be deleted at any time. Deletion permanently removes that session's event data.

**4. Ask Anthropic to remove its copies of local sessions.** For sessions you ran on your own computer with your claude.ai account, search **Settings** on claude.ai for **Delete sessions stored by Anthropic** and select **Delete**.

**5. Look for leftover Remote Control sessions.** Step 4 can also clear Remote Control sessions from claude.ai/code. If some are still listed there or among your archived sessions, delete them the way you delete a cloud session.